**Can I stop messages from other Claude Code sessions landing in the one I'm working in? Ideally I'd still know one was sent.**

The setting you want is `crossSessionInbound`, which governs how Claude Code treats cross-session messages. It chooses among three behaviors: Claude Code delivers the messages, shows a notice without delivering them, or refuses them.

The middle behavior fits what you describe, since you see a notice while the message itself isn't delivered. The key can go in any settings file, so you can put it in user settings (`~/.claude/settings.json`), project settings (`.claude/settings.json`) or local settings (`.claude/settings.local.json`), and an organization can deploy it in managed settings.